**Which location field holds which value for agent web search**

An IANA identifier such as "America/Los_Angeles" is the kind of value found in `timezone`, and an uppercase two-letter ISO 3166-1 code is what `country` holds. A state or region name appears in `region`, while the name of a city appears in `city`. These four read-only strings describe the approximate user location for a Managed Agents agent's web search. The Anthropic Terraform provider, currently beta pre-release software, returns them through the `anthropic_beta_agent` data source in this block:

```
tools.agent_toolset_20260401.configs.web_search.user_location
```